**Q: What's `phone_recording:master` for in Zoom's classic scopes, and which endpoints go with it?**

A: It is the subaccount scope for call recordings. The classic OAuth scopes reference in the Zoom plugin, part of `anthropics/knowledge-work-plugins`, gives its description as "View and manage subaccounts' call recording information." Five APIs are associated with `phone_recording:master`: Get user's recordings, Get call recordings, Get recording by call ID, Download a phone recording and Download a phone recording transcript. Even though the description includes the word "manage," each API on that list gets or downloads something. Among the recording scopes, Delete a call recording is listed under `phone_recording:write` and `phone_recording:write:admin` instead.